**Questions to ask when a Claude API bill is higher than wanted**

Is the same long context being resent on many calls? Is every task going to the same model, whatever its difficulty or volume? Does anyone know the size of a prompt before it goes out? Each question points to one of three cost optimization strategies for the Claude API. Resent context calls for prompt caching. Mixed workloads call for choosing the right model among Opus, Sonnet and Haiku. Unknown prompt sizes call for token counting before the request, which yields a cost estimate.